Built-in tools of a blank agent, `bash` among them, execute on a worker in self-hosted Claude Managed Agents. This affects the environment you select when you start a session in the server's browser console: it should be one that a worker is polling. If there is no worker, the session's first tool call waits until one runs it.